**Team plan member here. Can I see usage-credit spending in Claude Code?**

Yes, with `/usage`. Claude Code 2.1.236 made that command show the usage-credits spend row for Team and Enterprise members. The release also changed what appears before any spending has happened: a capped row is displayed at 0% rather than waiting until something is spent. If you are on a Team or Enterprise plan and running 2.1.236, the spend row appears in the `/usage` output, and a capped row reads 0% until the first credits are used.